To save setup time, a developer of a birdsong-identification service intends to copy his entire Anthropic settings folder into the container image. Only part of that folder belongs there.

A profile, the named configuration that the Claude SDK and the `ant` CLI read, is split across two files in the configuration directory. `<config_dir>/configs/<profile>.json` is non-secret and is safe to commit or build into an image. It holds `version`, the `authentication` block, `organization_id`, `workspace_id` and `base_url`, and it is how Workload Identity Federation parameters ship with a container.

`<config_dir>/credentials/<profile>.json` is secret. It contains `version`, the cached `access_token`, `expires_at` and, for interactive sign-in, `refresh_token`. The SDK writes it with mode `0600`. Copy the config file alone:

```dockerfile
ENV ANTHROPIC_CONFIG_DIR=/app/anthropic
COPY configs/production.json /app/anthropic/configs/production.json
ENV ANTHROPIC_PROFILE=production
```